Trying a redeploy is the way to settle doubt in a self-hosted Claude Managed Agents rollback. A redeploy starts the pre-upgrade release on the migrated database. If that release refuses the database, it leaves the database unchanged, and you can still restore your backup. One warning applies to older targets: when you redeploy 0.16.x or earlier, sessions that the new release served can fail or end after the rollback, and they can lose their `/workspace` files.